The post-parity burndown prompt in Anthropic's Claude Code Migration Kit tells Claude to use a workflow and to collect every `BUG(port)`, `TODO(port)` and `PERF(port)` marker from `[target tree]`, the placeholder for the tree being searched. These markers record what the language port deferred. Collection must be "mechanical grep, not memory". Claude's report then opens with the per-marker counts as a receipt, which the prompt defines as "the grep output, not a narrated total."